The 2025 Claude 4 Invite Sweepstakes notified potential winners by email. Each one had to reply with the requested information within 72 hours of the date the notice was sent. Missing that deadline meant forfeiting the prize, and Anthropic had the option of awarding it to an alternate winner. If a prize notification or the prize itself was returned as undeliverable, disqualification could follow and an alternate winner could be selected.